A solo founder has tried two styles of prompt. Spelling out every step produced code that followed his flawed plan faithfully. A one-line request produced something conventional that didn't suit his product.

The author of "A field guide to Claude Fable 5," writing about work with Claude Fable 5, describes instructing Claude as "a delicate balance." With instructions that are too specific, Claude follows them even when a pivot may be more appropriate. With instructions that are too vague, Claude often makes choices and assumptions based on industry best practices, which may not fit the task.

The author ties both outcomes to unknowns, the gaps between what Claude is given and the real conditions of the work. A person who doesn't account for them fails both ways, not knowing when the path is full of obstacles or when it is clear but Claude should still veer.